**Q: There's a nearly empty `util/` folder among the fixtures in the Anthropic PHP SDK repo. Is something missing from my checkout, or what's supposed to be in there?**

Nothing is missing. The `util/` directory in the fixtures of anthropics/anthropic-sdk-php is a placeholder for an upcoming assertion-helper package. The fixtures README says that the package will cover case discovery, capture parsing, and the deep-subset assertions that the primary tests will use. Those assertions check that each case's expected message is a deep subset of the message accumulated from its captured stream. According to the README, the package's API is under design, and only a stub lives in `util/` for now.